`CLAUDE_CODE_SHELL_PREFIX` is a Claude Code environment variable that puts a wrapper around the shell commands Claude runs on the user's behalf. Examples are Bash tool calls, hooks, and the commands that start stdio MCP (Model Context Protocol) servers. Its target is the work Claude carries out in a shell. Claude Code's own processes, such as the background service, are the job of a different variable, `CLAUDE_CODE_PROCESS_WRAPPER`.